# Decision guide: how far to take an on-call handoff in Claude Cowork

Claude Cowork can write a handoff brief covering a shift's pages, customer-support escalations and production deploys, so that the next on-call engineer knows what happened. How much setup is worthwhile depends on what you need.

**You need one brief before logging off.** Ask Cowork for it directly with a prompt. Claude Academy rates this Engineering use case at about 10 minutes.

**You want ready-made engineering workflows.** Add the Engineering plugin. Beyond standups it addresses code review, architecture decisions, incident response and technical documentation, and it runs either with your existing tools or on its own.

**The output should follow your standards every time.** Customize the plugin skill, or save what you just did as a skill of your own. The prompt "Make what we've done in this task so far into a skill, or edit the /standup skill with my feedback." covers both routes.

**You may forget at rotation change.** Schedule it. Either type `/schedule` in the prompt or open Scheduled in the Cowork sidebar. For a Monday handoff:

```
/schedule Every Monday at 9am, run /standup over the prior 7 days of pages, #support-escalations, and prod deploys, write the handoff to Platform/Oncall/<week>.md, and post it to #oncall.
```

The customized skill then writes the brief at the end of each rotation whether or not you remembered.

**Briefs vary from engineer to engineer.** Share your customized `/standup` with teammates. It brings along the channel list, status labels and team template, so everyone in the rotation produces the same brief.